**Reading external key configs in the Claude API**

A caller who wants to see which external key configs exist in their organization sends **GET** `/v1/organizations/external_keys`, the Claude API operation called List External Keys. When the caller already knows a config's ID and wants only that one, the request is **GET** `/v1/organizations/external_keys/{external_key_id}`, named Get External Key. Both reads are scoped to the caller's organization.